# Problem and Remedy: Time, State and Types in Claude Code Mod Work

A Claude Code mod is a plugin whose hooks module hooks the engine's events. Its tests use the kit imported from `claude-code/testing`, where a test is given the engine's `$` and a plugin's `on`. The situations below come up when writing and testing one.

**The mod reads environment variables or stored values.** The kit's `mock` answers the world beneath the mod from memory, noun by noun. Call `mock.env(on, variables)` to supply `$.env` and `mock.store(on, entries)` to supply `$.store`.

**The mod waits on time.** Call `mock.clock(on)` to answer `$.clock`. Moving the clock with `advance(ms)` resolves each wait the mod requested through `$.clock.sleep`, `after` or `every` as the clock crosses it.

**You need to inspect a dispatch before it answers.** Start the dispatch without awaiting it, then `await clock.settle()`, then look. The clock stays where it was.

**The test rendered a `Button` that must be pressed.** Use `$.ui.press({ plugin, key })`, which presses it the way a click in the terminal does.

**A tool's input has no type in your hook.** The declarations file `types/claude-code.d.ts` in the mods folder contains no tool table, so tool inputs are untyped there. A hook that reads a field, a Read's `file_path` for example, narrows it.

**You wonder whether those declarations match the engine.** The file is generated, and it is the same text, byte for byte, as the declarations embedded in the engine.